**Which Zoom granular scopes handle device groups and changing a device's association?**

Three endpoints in the "Devices" table of the Zoom plugin for Claude's granular OAuth scopes reference deal with this. "Get ZDM group info" lists `device:read:list_groups:admin` and `device:read:list_groups:master`. "Assign a device to a group" lists `device:write:group:admin` and `device:write:group:master`. "Change device association" is the exception, with `device:update:zdm_device_assignment:admin` as its only scope and no `:master` counterpart. None of the three appears without a suffix. The Zoom plugin is a partner-built plugin in Anthropic's knowledge-work-plugins GitHub repository.